**How the formula injection defense is applied**

The formula injection defense in Anthropic's claude-for-legal entity-compliance skill has two steps. First, Claude prefixes the cell with a single quote so the content is displayed as text and not executed:

```
'=SUM(A1:A10)
```

Second, in CSV output, embedded commas, double quotes and newlines are also escaped using RFC 4180 quoting. The rule covers every cell containing text from a document, a tool result or a user paste. Column headers that Claude controls and computed values that it produces are considered safe.